**Q: I just opened Claude Academy's AI-native SDLC playbook. How is it organized, and is it a sequence from start to finish?**

The core of the playbook is its plays, which are grouped into six stages: Plan, Design, Build, Test, Deploy and Maintain. Taken together, those stages cover the complete software development lifecycle (SDLC), the process that moves software from idea to production. The stages are non-linear, so the grouping is not a fixed order that runs from Plan through to Maintain. What does connect the plays is their dependencies: each play names the ones it depends on under "Prerequisites," and a dependency graph illustrates those relationships.